# Briefing: The Claude Code Migration Kit

**What it is.** The Claude Code Migration Kit, in the GitHub repository anthropics/code-migration-kit-with-claude-code, collects the prompts, templates and scripts for running large-scale language migrations with Claude Code. It accompanies the blog post "How Anthropic runs large-scale code migrations with Claude Code".

**Status.** The repository is reference code. It is not actively maintained, and its issues and PRs are not monitored.

**Scope.** By default the kit handles structure-preserving migrations, which keep the same architecture and data structures and change only the language. That case is mechanical enough to template. A team that redesigns while it migrates will find that parts of the kit change and one part becomes invalid.

**Provenance.** The README describes the prompts as reconstructions rather than transcripts. They were generalized and reviewed against real production migrations, among them Bun's 1M+ line Zig→Rust port. The real artifacts were messier and more specific: for the Bun port, the "prompt" was a 576-line rulebook, PORTING.md, plus a one-sentence kickoff.

**Process.** The work runs in six steps:

1. Create the map and the rules.
2. Stress-test the rules.
3. Translate everything.
4. Compile.
5. Run it, with hello world and then smoke tests as the cheap end-to-end proof before the expensive one.
6. Match behavior, either by burning down the inherited test suite or by building a parity referee against the old code; `prompts/06-post-parity.md` is used after the gate.

**Doctrine.** One principle governs all six: "you don't fix the code — you fix the process that produced the code." Fixer agents burn down individual failures. A failure that recurs indicts a rule, and that rule is amended.